`deployment.paused` is one of several Claude Managed Agents (beta) webhooks worth subscribing to in addition to `session.status_idled`. Along with `deployment_run.failed`, it covers scheduled runs that fail to start a session. `session.budget_reached` and `session.status_terminated` report sessions that reach a budget or terminate, and `vault_credential.refresh_failed` reports MCP OAuth credentials that cannot refresh.

```text
session.budget_reached
session.status_terminated
deployment_run.failed
deployment.paused
vault_credential.refresh_failed
```